**Output files of the Receipts plugin**

Receipts, the Claude Code plugin that generates a personal impact report, writes two files to the user's home directory. The first is a markdown report, suited to pasting into a doc or a review. The second is a self-contained HTML receipt that can be opened or attached; it has an **Export CSV** button and prints to a clean PDF. The plugin does not publish anything anywhere.